**How does the preserved thinking checker in Claude Code work out where my integration goes wrong? I assumed it only reads source files.**

It uses actual requests too. `/claude-api preserved-thinking-migration`, part of the `claude-api` skill, looks for edits to the prefix, meaning the `system` prompt, `tools`, and messages that precede a `thinking` block and must stay unchanged for the block to remain valid.

The opening step, Scope, determines whether your integration is affected. It then sends three test requests to verify that the Claude API reports an edit made on purpose. The next step, Find, records a few multi-turn sessions from your own application and diffs each request against the one that follows. From those diffs it produces a list of every location where your code modifies the prefix.